**Troubleshooting briefing for nf-core/sarek 3.7.1**

Four failure cases are covered in the nf-core/sarek reference that ships with the nextflow-development skill of Anthropic's Bio-Research plugin (GitHub repository anthropics/knowledge-work-plugins).

**BQSR fails.** BQSR is the base quality recalibration step. The advice is to check that known sites are available for the genome in use. For non-standard references, skip the step with `--skip_bqsr`, a parameter that is false by default.

**Mutect2 finds no variants.** GATK Mutect2 (`mutect2`) is a somatic caller run on a tumor-normal pair. Verify the pairing in the CSV samplesheet by reading the `status` column, where 0 marks a normal sample and 1 marks a tumor sample.

**The run is out of memory.** For whole-genome sequencing (WGS) data, the recommended setting is:

```bash
--max_memory '128.GB'
```

**DeepVariant on a GPU.** Make sure the NVIDIA Docker runtime is configured. The GPU is optional for `deepvariant`, which is one of four germline callers offered through `--tools`. The others are `haplotypecaller` (GATK HaplotypeCaller), `freebayes` (FreeBayes) and `strelka` (Strelka2 germline).

**A caution on versions.** All of this advice comes from a file pinned to sarek version 3.7.1. Anyone updating to a new version is told to check the releases page at https://github.com/nf-core/sarek/releases for breaking changes and to change the version written in the commands, which appears there as `-r 3.7.1`.